The Amazon Redshift Data API's size and duration quotas are listed in the redshift-api skill of Anthropic's claude-tag-plugins repository. A cluster or workgroup may have 500 active statements, meaning those in `SUBMITTED` or `STARTED` status. A query string may be 100 KB and a result row 64 KB. Statements may run for 24 hours, and results are retained for 24 hours. `BatchExecuteStatement` takes 40 statements, and the `ClientToken` idempotency window is 8 hours. Result size is capped at 500 MB after gzip compression; for larger results the reference advises `LIMIT` or `UNLOAD` to S3.